Halfway through a quarter, a regional sales director wants to know how his region's spending compares with what was planned and what the latest projection says. He doesn't write queries and doesn't want to wait for an analyst. The Datarails FinanceOS connector, listed on Claude's plugin marketplace, links Claude to a company's consolidated financial data: actuals (what really happened), budgets, forecasts and business metrics. He can type the question in ordinary words, such as how actual spending compares with budget so far this quarter. According to the listing, the answers are "grounded in your live finance tables," meaning Claude draws on the current data held in Datarails. Because actuals, budgets and forecasts all sit within its reach, one conversation can cover all three.